`user_profile_id`, the parameter of the Claude API endpoint `POST /v1/organizations/external_keys` that binds a key to a customer's user profile, should be omitted only for your organization's own key and never for a customer's. A key created without it can only be attached to a Workspace that has no user profile, and a profile can't be added to the key afterward. This body suits an organization's own key:

```json
{
  "provider_config": {
    "kms_arn": "arn:aws:kms:us-east-1:111122223333:key/abcd1234-5678-90ab-cdef-000011112222",
    "type": "aws"
  }
}
```